**Q: Our server has a flag whose name plainly says it switches a security feature off. I assume the Claude Security configuration audit will report it, at least when it's combined with other options?**

It won't. The Configuration Interaction Audit in the Claude Security plugin for Claude Code calls such a flag a self-describing disable switch, and it has no interest in one, alone or in any combination, because its effect is the documented intent. Findings are exclusively joint effects the developer did not intend. The audit targets implicit interactions, for example two enabled features where something about one makes the other unusable while leaving its code reachable, or implicitly disables a security-sensitive part of it.